Strict test enforcement is the only case in which one hookify example rule recommends being enabled. The reason lies in its behavior, which its own note describes as follows: "This rule blocks stopping if no test commands appear in the transcript." Hookify, a plugin in Anthropic's claude-plugins-official repository, ships that example in a disabled state, with `enabled: false` in the file's YAML frontmatter. The rule in question is `require-tests-run`.